A developer at a translation agency labels every setting "company default" in her Slack admin page whenever its source type contains the word `default`. Colleagues then look in claude.ai for values that nobody ever set.

Her page reads from the Claude Tag API (beta, Claude Enterprise organizations only), where a channel's setting can come from three levels: the channel, its workspace, or the Slack defaults. Slack defaults are the organization-wide values set in claude.ai. In a channel's `sources` object, two similar type names mean different things:

```json
{
  "instructions": [{ "type": "slack_default" }],
  "reply_mode": { "type": "default" }
}
```

`slack_default` says the value comes from the organization's Slack defaults. Plain `default` says that none of the three levels sets the value, so the built-in one applies. She needs an exact match on the type and two separate labels.